# Review comments: porting a Managed Agents workflow setup to Go

A teammate proposed moving an agent that uses dynamic workflows (beta, Claude Managed Agents) to the Go SDK. With this feature, the session's agent writes a workflow, a program that runs many other agents. The review quotes four lines from the proposal.

> "Switch the feature on with `workflows` in `multiagent`."

The location is right, since that setting turns dynamic workflows on or off, but Go capitalizes the names. The spellings are:

| Name | Java, PHP | C#, Go |
| --- | --- | --- |
| `multiagent` | `multiagent` | `Multiagent` |
| `workflows` | `workflows` | `Workflows` |
| `predefined_agents` | `predefinedAgents` | `PredefinedAgents` |

> "List every agent a run might use in `PredefinedAgents`."

Only predefined agents, the ones we supply, go in that list of `Workflows`. A run can also use inline agents, which the workflow program defines on its own.

> "Create a thread per agent and copy the input files to each."

Neither step is needed. The server creates a session thread for each agent as the workflow needs it, and all of the run's agents work with the same files in the session's sandbox.

> "The session's agent reads each result and prompts the next agent."

Results go to the workflow program instead. The program can fan out, meaning it runs many agents at the same time, and it can hand one agent's result to another. Choosing which agents run next and writing their prompts are also the program's jobs. Please correct this line before merging.